Before swapping the logo of an insurance-quote summarizer, its product manager drafts a warning email: brokers with large monthly allowances might be cut down to $50 while Anthropic looks at the change. She can throw the draft away.

The summarizer bills brokers through Linked billing, a beta part of Claude Platform OAuth, and each broker's spend cap limits what the app can bill that organization per month. While a live app's change is in review or not approved, an organization that is already linked keeps its cap setting, whether that's above $50 USD or no cap at all. Only changes to a cap follow the testing rules, which allow at most $50 USD. Saved caps also survive in the other direction: one set while the app was in testing stays after the app goes live, and the customer can then raise or remove it.